**Crediting a correct paraphrase in summary tests**

*Our attorney's reference says "the tenant pays rent monthly." Claude wrote "payments from the lessee fall due each month." Which metric treats those as close?*

Contextual embedding similarity is designed for that case. You create an embedding, a vector representation of the text, for the Claude-generated summary and another for the reference summary. Then you calculate how similar the two vectors are, often with cosine similarity.

A higher score indicates that the generated summary captures the semantic meaning and context of the reference, even if the exact wording differs. That sets it apart from ROUGE and BLEU, which score overlap and matching phrases against the reference. Include it as one metric in your empirical evaluation of the legal summarization prompt.